Every value typed into the settings form of a newsletter headline tester arrives as text. The response-length field therefore reaches the Claude API as `"max_tokens": "200"`, a string, and the call fails with HTTP 400 `invalid_request_error`. Sending `"max_tokens": 200` fixes it, because the API expects an integer there.

A small check before each request prevents this whole family of errors. Three parameters are required:

- `model`, a valid model ID
- `max_tokens`, a positive integer
- `messages`, a non-empty array

The Claude API returns the same 400 `invalid_request_error` when any of the three is missing, when `messages` is empty, when a parameter has the wrong type, or when the body is malformed JSON. A 400 is not retryable, so the headline tester converts and validates the form values before sending rather than trying again afterwards.